**Freeing quota without losing the record**

A finished Claude Managed Agents resource usually should stop running and stop using workspace quota, yet remain retrievable for an audit later. One verb does all of that, shutting down any live container while preserving the record: archive, which suits most workflows. A different need arises after a test run, when the record itself should disappear. Removing it entirely is the job of delete, which only some resource types support.